**So much code for one POST?**

*Renewing an OAuth token is normally five lines. Why is Anthropic's Python refresher for Linked billing customers so defensive?*

With Linked billing (Claude Platform OAuth, in beta), each refresh replaces the refresh token you sent. If the replaced token arrives again after 30 seconds, the customer's connection ends and nothing can bill them until they link again. The Python sample guards against that resend in four ways: it takes a lock per connection, saves a hold on the stored tokens before sending, permits at most one quick second request, and retries only the write to your secret store. Keep all four when you adapt it, and respect the comment above the first request:

```python
# Don't add retries: a late retry ends the customer's link.
```